A brewery-management vendor supports customer integrations in many languages. Its developer needs a cheat sheet for one action: taking the spending limit off a recipe-scaling job.

In Claude Managed Agents (beta), this is a session update that passes `"budget": null` on a session created with a budget. Each SDK spells the null differently:

| SDK | Removal |
| --- | --- |
| Python | `budget=None` |
| TypeScript | `budget: null` |
| Ruby | `budget: nil` |
| C# | `Budget = null` |
| Java | `.budget(Optional.empty())` |
| Rust | `.budget(Nullable::Null)` |
| Go | `Budget: param.NullStruct[anthropic.BetaManagedAgentsBudgetLimitParam]()` |
| PHP | `requestOptions: ['extraBodyParams' => ['budget' => null]]` |
| CLI | `--budget null` |

The sheet needs a warning at the top: removal is irreversible, and the session can't be given a budget again. Work that paused at the cap resumes automatically once the budget is removed.